**The multi-format transcript example (Zoom plugin, RTMS skill)**

The multi-format transcript example in the Zoom plugin's RTMS skill generates VTT, SRT and TXT transcripts simultaneously. It creates the directory `recordings/${streamId}`, where `streamId` is `payload.rtms_stream_id`, using `fs.mkdirSync(baseDir, { recursive: true })`. For every segment delivered to `client.onTranscriptData`, it takes the speaker from `metadata.userName` and appends a `userName: text` entry to `transcript.vtt`, `transcript.srt` and `transcript.txt`.

```javascript
const baseDir = `recordings/${streamId}`;
fs.mkdirSync(baseDir, { recursive: true });

client.onTranscriptData((buffer, timestamp, metadata) => {
  const text = buffer.toString('utf8');
  const userName = metadata.userName;
  // build vttLine, srtLine and txtLine, each containing `${userName}: ${text}`
  fs.appendFileSync(`${baseDir}/transcript.vtt`, vttLine);
  fs.appendFileSync(`${baseDir}/transcript.srt`, srtLine);
  fs.appendFileSync(`${baseDir}/transcript.txt`, txtLine);
});
```